Five tool names cover the kubectl work that lies outside getting, describing, creating, applying, deleting and reading logs: `kubectl_scale`, `kubectl_rollout`, `kubectl_patch`, `kubectl_context` and `kubectl_generic`. Their shared prefix refers to kubectl, the command-line tool for Kubernetes. All five are included in the Kubernetes MCP Server, the plugin on claude.com's Claude marketplace that connects to a Kubernetes cluster and manages it.